An insurance-quoting startup has had an admin create its `org:admin` federation rule in the Claude Console. Now a Python provisioning job must use it, on a runner that still carries an old API key in its environment.

Workload Identity Federation is configured through environment variables:

```bash
export ANTHROPIC_FEDERATION_RULE_ID=fdrl_...
export ANTHROPIC_ORGANIZATION_ID=00000000-0000-0000-0000-000000000000
export ANTHROPIC_SERVICE_ACCOUNT_ID=svac_...
export ANTHROPIC_IDENTITY_TOKEN_FILE=/path/to/jwt
unset ANTHROPIC_API_KEY ANTHROPIC_AUTH_TOKEN
```

The service account ID is the rule's target, and `ANTHROPIC_IDENTITY_TOKEN` can stand in for the file variable. The Claude Python SDK client is then built with no arguments:

```python
client = anthropic.Anthropic()
```

Both `ANTHROPIC_API_KEY` and `ANTHROPIC_AUTH_TOKEN` take precedence over federation, so the leftover key has to be unset. The SDK also accepts these settings as explicit constructor arguments. A rule enabled for all workspaces or more than one additionally requires `ANTHROPIC_WORKSPACE_ID`.